Which system should supply the headline sales figure when several disagree? A bike shop's part-time bookkeeper asks this after the shop connects its accounting software, its payment processor and its online store.

The business-pulse skill in Anthropic's Small Business plugin sets a fixed order for choosing the revenue source. The ledger comes first, whichever is connected; if two are connected, it is the one the owner names as the source of record. The processor comes next, then the storefront. A single source is chosen because summing them inflates revenue.

Everything below the chosen source supplies detail, not totals: channel splits, product splits and settlement timing. For the bike shop, the ledger gives the total and the others add that detail, as in the skill's example:

```
Revenue — AUD 43,200 MTD (source: Xero; Shopify used for product mix)
```